**Q: What areas does the model audit in the 3-statement-model skill cover?**

Anthropic's 3-statement-model skill, found in the financial-services GitHub repository, sorts its audit checks for completed templates into eleven categories, numbered 1 to 9 with two lettered additions:

- 1: Currency consistency
- 2: Balance sheet integrity
- 3: Cash flow integrity
- 4: Retained earnings
- 5: Working capital
- 6: Debt schedule
- 6b: Equity financing
- 6c: NOL (net operating loss) schedule
- 7: Scenario hierarchy
- 8: Formula integrity
- 9: Credit metric thresholds

The statuses of these categories are aggregated into a single master check for the model.